A leading slash usually means the root of the filesystem, and that is what the developer of a solar panel monitoring dashboard assumed. She attached meter readings at `/data.csv` and wrote a prompt that sends the agent to exactly that location, where nothing exists.

Claude Managed Agents (beta) treats `mount_path`, the field that places a file in the sandbox, differently. The value should be absolute, starting with `/`, yet it is rooted under the session's uploads directory. Her Python SDK call on the Claude API is already correct:

```python
session = client.beta.sessions.create(
    agent=agent.id,
    environment_id=environment.id,
    resources=[
        {"type": "file", "file_id": file.id, "mount_path": "/data.csv"},
    ],
)
```

That entry puts the readings at `/mnt/session/uploads/data.csv`. The slash stays in the request, and the prompt is what needs updating, so that it names the full location.